Asking Claude to compare a photo with an uploaded document calls for a single user message containing both items and the question. With the beta Anthropic Rust SDK, build an array: call `.into()` on each image block and document block, and add the question through `ContentBlockParam::text("How do these compare?")`. That array becomes the argument to `MessageParam::user`.

```rust
let question = MessageParam::user([
    ImageBlockParam::from_url("https://example.com/photo.jpg").into(),
    DocumentBlockParam::from_file_id("file_abc123").into(),
    ContentBlockParam::text("How do these compare?"),
]);
```